**Handing a tool's output back to the assistant in MCP sampling**

Once a tool has run during Model Context Protocol (MCP) sampling, its output returns from the user side to the assistant in a block like this one:

```json
{"type": "tool_result", "toolUseId": "call_abc123", "content": [{"type": "text", "text": "Weather in Paris: 18°C, partly cloudy"}]}
```

Those three fields are mandatory, while `structuredContent`, `isError` and `_meta` may be included or left out. The block's interface is `ToolResultContent`, which protocol version 2026-07-28 deprecated under SEP-2577 and which stays specified for a minimum of twelve months.